A developer building an org-chart generator wants each employee record to contain further employee records for direct reports. She points the `manager_of` field back at the whole schema, and the Claude API accepts the request for Claude Opus 4.8:

```json
{
  "type": "object",
  "properties": {
    "name": { "type": "string" },
    "manager_of": { "$ref": "#" }
  },
  "required": ["name"],
  "additionalProperties": false
}
```

The top-level name looks fine, but she gets nothing usable for the nested record, and no error appears.

She is using structured outputs, which constrain output to a JSON schema, and `"$ref": "#"` is a reference to the root schema. On Claude Mythos Preview and models numbered 5.5 or lower, the API accepts that reference outside `$defs` and `definitions`, but Claude can't nest a value there. The output has an empty or invalid value. Acceptance of the request is therefore no sign that the nesting works, and her schema needs a design without that root reference.